# Troubleshooting: on-demand runners stop after about a minute

**Applies to:** Claude Code self-hosted environments (public beta, Team and Enterprise plans) in which an orchestrator runs a `spawn-runner` hook to start a runner for each spawn request.

**Symptom.** Every on-demand runner stops roughly 60 seconds after its hook starts, and the hook is then invoked again for the same session. Sixty seconds is the default `--hook-timeout`. With a custom value, the runners last that long instead.

**Likely cause.** The hook launches `claude self-hosted-runner` on the orchestrator's own host and waits for it, either by running it in the foreground or by calling `wait`. Such a hook has not finished when `--hook-timeout` ends, so the orchestrator stops it together with everything running under it. That includes the runner and the session's Claude process, so a turn in progress is cut off.

**How to confirm.** Search the orchestrator's log for this line, and check that it appears on every spawn request:

```text
timed out after 60000ms, sending SIGTERM to process tree
```

The number is `--hook-timeout` expressed in milliseconds, so it differs when you set your own timeout.

**Fix.** Change the hook so that it submits the runner to your platform and exits 0.

**What does not help.** A larger `--hook-timeout` leaves the cause in place. The orchestrator still stops the runner, only later.

**Related consideration.** Starting the runner from the hook also decides where sessions execute. A runner that the hook starts itself runs sessions on the orchestrator host, the machine that holds the environment secret.